Devon's pharmacy app stores medications, test names and diagnoses under labels that his team invented years ago. A new partner wants the data sent with standard codes, and the requirements email names three vocabularies that Devon has never worked with: LOINC, SNOMED CT and RxNorm.

All three are healthcare coding systems, and all three are covered by the FHIR Developer agent skill for Claude Code. The skill provides Claude Code with specialized knowledge of HL7 FHIR R4, a standard for healthcare data exchange, and the coding systems LOINC, SNOMED CT and RxNorm are part of that knowledge. Converting healthcare data to FHIR format is one of the jobs the skill is designed for. Devon sets it up in Claude Code by running `/plugin marketplace add anthropics/healthcare`, followed by `/plugin install fhir-developer@healthcare`.